**Decision Guide: Four Needs and the RevenueCat Plugin Tool for Each**

The RevenueCat plugin for Claude Code manages a RevenueCat in-app purchase backend through slash commands and specialized agents. This guide matches four situations to the tool that addresses each one.

**You want to see how the project is configured.** Run `/rc:status`. It gives a quick overview, with counts and health indicators covering the project's apps, products, entitlements, and offerings.

**Subscriptions or purchases are failing.** Describe the problem to engage the Troubleshooting agent, for example by saying "my users can't restore purchases on Android". The agent diagnoses subscription and purchase issues systematically. Its checks cover product configuration, entitlement wiring, webhook setup, and platform-specific gotchas, of which iOS 18.x StoreKit bugs are an example.

**You need keys and code for the SDK.** Run `/rc:apikey`. The keys it retrieves are the project's public SDK keys, and they come with Swift, Kotlin, or JavaScript code that is ready to use.

**The app needs a paywall.** Use the Paywall Builder agent, which creates styled paywalls that are integrated with the app's design system.

The first two situations are the easiest to confuse, since products and entitlements figure in both. The difference lies in purpose: `/rc:status` summarizes the configuration, while the Troubleshooting agent works through a subscription or purchase issue and also looks at webhooks and platform-specific problems.